A team running a travel-booking assistant on Claude Sonnet 5.5 has the model skip reasoning before it responds while it calls flight and hotel tools. They raise effort to `xhigh`, and the Claude API returns a 400 error saying the level "is not supported when thinking is disabled on this model." That puzzles them, since their request never contains the word `disabled`.

Their setting is `"between_tools"`, the thinking type that Claude Sonnet 5.5 takes in place of `"disabled"`. In these error messages, "thinking is disabled" covers both values. The `high` ceiling on effort therefore applies to `"between_tools"`, and `xhigh` and `max` are rejected with it. These request fields stay within the limit:

```json
{
  "model": "claude-sonnet-5-5",
  "thinking": {"type": "between_tools"},
  "output_config": {"effort": "high"}
}
```

For `xhigh` or `max`, the team needs adaptive thinking: leave out `thinking` or send `{"type": "adaptive"}`.